The last time Elise shared a plan with exact ship dates, clients of her accounting-software company treated each date as a promise. Now leadership and several customers are asking for the outlook again, and she wants a layout that doesn't imply more certainty than she has.

The roadmap-update skill in Anthropic's Product Management plugin points to Now/Next/Later, which sorts work into committed items (current sprint or month), planned items (next 1-3 months) and directional bets (3-6+ months). The skill calls it "the simplest and often most effective roadmap format" and gives its use as "Most teams, most of the time." According to the skill, it is especially good for communicating externally or to leadership because it avoids false precision on dates. The same skill says a Timeline / Gantt view is not good for communicating externally, since it creates false precision expectations.